**Q: How big is the Zoom Marketplace API?**

According to the Zoom plugin's reference file `marketplace-apps.md`, in Anthropic's knowledge-work-plugins repository, the Zoom Marketplace API has 27 endpoint operations across 19 path templates. Operations outnumber paths because some paths accept several HTTP methods: `/marketplace/apps` takes both GET and POST, for instance. The operations are grouped under 3 tags. App holds 23 of them, Manifest holds 3, and Apps holds 1. App and Apps are separate tags despite the similar names, and the single Apps operation is `POST /zoomapp/deeplink`.